Reading the duplicates that the Compliance API Activity Feed records for a linked organization requires a key restricted to that organization. These duplicates, called copies, mirror sign-ins, sign-outs, and some setting changes recorded once for the parent organization. A developer holding a parent organization key sees no copies under any filter. That developer reaches the originals instead, by calling `GET /v1/compliance/activities` without the `organization_ids[]` filter.